**Got my compaction block back from Claude, I have the turns I held out, and the user just typed something new. How do these three pieces fit together?**

For keep-tail compaction (beta), the next request's `messages` run in this order:

1. The compaction block that the API returned, which holds the summary of the older turns.
2. The kept turns, meaning the recent turns you left out of the compaction request.
3. The new `user` message.

Leave the middle piece unmodified. The kept turns go back exactly as they stand in your history, and that includes their thinking blocks, so don't trim, reword or filter them. This continuing request carries the `compact-2026-09-04` beta header, just as the compaction request did.